**Worked Example: Pendo's Novus and a Weak Checkout Funnel**

Zain Lakhani, Pendo's Chief AI Officer, used a checkout page to explain how Novus, Pendo's product for finding and fixing usability issues, handles a problem. A funnel here means a sequence of steps that users pass through, such as checkout followed by order confirmation.

*Setup.* The user links their codebase on GitHub and installs a Novus snippet, which detects clicks and records session replays.

*Session.* Lakhani said that each time Pendo starts a customer workflow, it spins up a Claude Managed Agents session on the cloud. Pendo goes directly to Claude and no longer routes through its own infrastructure for the intelligence. The session is given a copy of the customer's question, the intelligence insights and what was learned from past sessions, paired with Pendo data, and it returns results.

*Data access.* Whenever the agent runs on top of a customer's codebase, Pendo gives it MCP tools, which let it talk to the underlying Novus data. In Lakhani's illustration, an agent looking at the checkout page also knows that the page gets a thousand clicks a day while conversion to order confirmation is only 3%.

*Investigation.* The agent examines click data, session replays and funnel metrics, then reviews the code files between those steps to find fixes.

*Output.* Novus surfaces insights continuously. One might read, "We noticed a drop in this funnel from checkout to order confirmation. There are a bunch of flags. Here's a PR." That pull request is generated by Managed Agents.

The pattern matches what Lakhani said most of Pendo's current work does: detect what is happening inside an application and cross-reference it with the code, as when a drop-off turns out to come from a button below the fold. He said Novus targets "product engineers" who ship code, the users who replaced product managers reading dashboards.